**Whole frames only from a CNC router's control PC**

A cabinet shop reaches its CNC router's control PC through a capture box that delivers full frames and no sharper crops. Whenever Claude asks for a closer look, the agent's code replies with an error. The same tool definition also goes out on every turn of a long job.

One edit to the `computer_toolset_20260801` entry of Claude's computer use tool handles both:

```json
{
  "type": "computer_toolset_20260801",
  "configs": {
    "zoom": { "enabled": false }
  },
  "cache_control": { "type": "ephemeral" }
}
```

The `zoom` member, which captures a region at full resolution, is on by default. An environment unable to produce those images should withhold it through `configs` instead of leaving it enabled and returning errors. The `cache_control` line sets a prompt caching breakpoint at the toolset definition.